If an unrelated workload in your cluster can fetch metrics from self-hosted Claude Managed Agents server pods without presenting a credential, check how metrics were enabled. The server Helm chart opens port 9464 on each server pod, and the Prometheus endpoint there is unauthenticated. A NetworkPolicy that blocks the traffic is what shuts out other clients with a route to the pod's address. The same-machine alternative, `localhost:9464`, is what you get by setting `OTEL_METRICS_EXPORTER` to `prometheus` and leaving the address unset.